**Automatic merge conflict resolution in Claude Code**

Automatic conflict resolution is something Claude Code can perform while merging branches from Git worktrees, the separate project copies used for parallel work. It draws on its understanding of the changes made in each branch to settle the conflict. A typical merge prompt has Claude Code examine the worktree's latest commit first, merge the branch from the root directory, and then handle whatever conflicts appear, listing them with commands such as `git status`.